"Alts held away" is the line for alternative investments in the `/pre-meeting` template of Anthropic's Claude for Financial Advisors plugin. It reports positions, the alts platform's own total where it gave one, and upcoming capital calls, notes that they are not in assets under management (AUM) or drift, and points to the `/alts-brief` skill. A failed check reads "not checked — run /alts-brief if the household holds alts". The line is omitted when no alts platform was read. A platform whose holdings the document already reads, such as Addepar, is not an alts read, so its alternative positions stay in Holdings.